**The 11-tool approval limit in Claude's Microsoft 365 connector**

Write tools let Claude act in Microsoft 365 on a member's behalf rather than only read and search. In Team and Enterprise organizations that added the connector before November 9, 2026, eleven of these tools carry a default limit: users cannot choose Always allow for them, so in chat and in Cowork they confirm every use. Anthropic will remove the limit on or after December 9, 2026.

The eleven tools fall into three groups:

| Service | Limited tools |
|---|---|
| Outlook | send an email, forward an email, send a draft, set automatic replies |
| Calendar | create, change, delete, or respond to an event |
| Teams | send a chat message, post in a channel, reply in a channel |

Starting a new Teams chat is not on this list, and it can be set to Always allow.

Install date decides who is affected. An organization adding the connector for the first time after November 9, 2026 does not have the limit. Removing the connector and adding it back is no way around it, because doing so usually keeps the original install date.

When the limit is removed, any of the eleven tools that an admin has not set individually becomes Needs approval. That happens even where the connector's default restriction is No restriction; the exception is a connector set to Blocked as a whole, whose tools stay blocked. Saved settings are kept, so a tool an admin set to Blocked remains Blocked.

Organizations that have enabled HIPAA stand outside these changes to default blocks and limits. They receive no notice, and the limit does not end for them by setting Always allow or by adding the connector for the first time.